"Allow action? y/n" is all that a school librarian sees when a book-ordering agent wants permission, and she says yes without knowing to what.

A prompt raised from `confirm` in the Claude SDK browser toolset (beta, Python and TypeScript) should name three things: the member being called, the page's URL and the call's input. Anthropic's Python example composes it inside the `confirm` callable:

```python
name = context.member
detail = shown(context.input.to_dict())
page = context.tab_url
where = shown(page) if page else "a tab with no URL"
question = f"Allow {name} on {where}?\n{detail}"
```

`context` is the `BetaConfirmContext` argument, and `shown()` is `json.dumps(value, ensure_ascii=True, indent=2)`, which escapes characters outside printable ASCII that may come from the page. The fallback phrase covers a tab without a URL. The question then goes to `ask_user()` (TypeScript: `askUser()`), a function that the developer writes, and its answer decides whether the call runs.